**Requests to our server fail since we upgraded self-hosted Claude Managed Agents from 0.16.0. Network-wise, where do I look first?**

Two network setups can cause this after an upgrade from 0.16.0 or earlier.

The first is a proxy or firewall that has rules for `/cma-onprem/` paths and no matching rules for `/cma-server/`, the prefix that the new release calls. Add the same rules for `/cma-server/`, and keep the `/cma-onprem/` ones for old sandboxes and the server's console.

The second applies on Kubernetes: the dispatcher, which manages sandboxes, has an `ANTHROPIC_BASE_URL` that answers with a redirect. The new dispatcher doesn't follow redirects, so set the value to your server's final address. Stop the dispatcher before changing it, because a running dispatcher can delete sessions' files when that value changes.